Before any Westlaw Deep Research begins through the CoCounsel Legal plugin, Claude is directed to confirm that the plugin's MCP server is reachable. When the check shows no connection, the instruction is to tell the user and go no further. The required server is named `cocounsel-legal`, and the rule is the prerequisite of the `cocounsel-legal:deep-research` skill in anthropics/claude-for-legal.